An app on the Claude Agent SDK for TypeScript can learn two things from Read tool results since release 0.3.346. Whether a notebook was returned only in part shows in the optional `part` field, present when `cells` is incomplete and carrying `firstCell` and `totalCells`. The reason a file would be refused by Edit and Write shows in the optional `notText` field of the file output.